Nine times out of ten, the Claude Opus 5 agent behind a point-of-sale company's patch queue gets the fix right. With so little room to improve, the lead doubts that Claude Opus 5.5 offers anything.

Where an older model already solves most tasks, the cost of each attempt decides what an upgrade saves. On Anthropic's SWE-bench Pro subset, a test-checked coding benchmark, the score stayed about the same: 91.9% of tasks solved with Claude Opus 5 and 92.8% with Claude Opus 5.5. Cost per solved task fell 78%, or about 69% at Claude Opus 5's prices.

Each model ran at its default effort, the setting for thinking, tool calling, and self-verification. That default moves from `high` on Opus 5 to `medium` on Opus 5.5, so the lead should sweep effort on the new model while comparing costs.